On the Claude Platform, the faster and less expensive companion to Claude Opus 5.5, by Anthropic's own description, is Claude Sonnet 5.5. Anthropic frames the relationship as complementary: Sonnet 5.5 arrives alongside Opus 5.5 and offers more speed at lower cost. The company uses this framing to introduce its webinar on choosing between the two models, "Building with the Claude 5.5 Family: Choosing the Right Model and Getting More from Every Token."